**How would a Claude for Legal plugin know how my team likes to handle things? Our playbook is pretty particular.**

Each practice-area plugin in Claude for Legal (anthropics/claude-for-legal) is built around two pieces that serve this purpose. One is a cold-start interview, which learns your playbook. The other is a practice profile in a file called `CLAUDE.md`, and every skill reads from it. The practice-area plugins cover three settings for legal work: in-house, firm and academic. In all three, a plugin has that same pairing of interview and `CLAUDE.md` profile. The README also lists the practice profile among the things to tune to how your team works.